**Typefaces named in `<frontend_aesthetics>`**

`<frontend_aesthetics>`, the frontend design system prompt that Anthropic publishes as a sample with its advice on Claude Opus 4.5 and Claude Opus 4.6, mentions specific typefaces. Its avoid list includes this line:

```text
- Overused font families (Inter, Roboto, Arial, system fonts)
```

Space Grotesk appears later as an example of a common choice that Claude converges on across generations. The prompt asks for beautiful, unique and interesting fonts that elevate the frontend's aesthetics.